**Where an external key comes from, and what Claude Platform records about it**

In Claude Platform's Admin API, an *external key* is the record that represents a customer-managed encryption key (CMEK). The encryption key itself begins life elsewhere. The customer first makes it in AWS KMS, Google Cloud KMS, or Azure Key Vault, and the Admin API call then tells Claude Platform which key to use. That ordering explains why the values copied during the provider's setup have to be saved: they become the arguments of the call.

In the Python SDK, the record is made with `client.organization.external_keys.create()`, which does the same job as **Add key** in the Claude Console. It receives a friendly `display_name`, `geo="us"`, and a `provider_config` dictionary. The dictionary's `type` names the provider as `"aws"`, `"gcp"`, or `"azure"`. A Google Cloud KMS key is located by its full resource name, given in `key_name`:

```python
client = anthropic.Anthropic()

external_key = client.organization.external_keys.create(
    display_name="<friendly-name>",
    geo="us",
    provider_config={
        "type": "gcp",
        "key_name": "projects/<your-project-id>/locations/<region>/keyRings/<your-keyring-name>/cryptoKeys/<your-key-name>",
    },
)
```

That one string spells out the project, location, key ring, and key, in that order.

The organization has to be ready before this call is made. CMEK must be turned on for it, the Compliance API must be on, and Anthropic must have approved it for Access Transparency.

Creation is the first of three Admin API calls, followed by validation and attachment to a workspace. The sequence belongs to Claude Platform. An organization on Claude Enterprise, Claude Platform on AWS, or Claude Models on Google Cloud (Anthropic managed) uses the CMEK setup steps for its own platform. The key's provider and the organization's platform are separate questions, so a key held in Google Cloud KMS can be registered this way by an organization on Claude Platform.